Beta status applies across the board to the session viewer of Claude Managed Agents: on every model, and whether the platform is Claude Platform on AWS or the Claude API. The viewer, which shows what an agent did in a session, is always on and needs no enabling. Using Managed Agents through the API does carry one requirement tied to the beta, namely sending the beta header `managed-agents-2026-04-01`.